**Decision guide: which part of Vapi MCP answers which need**

The Vapi MCP connector in the Claude marketplace gives Claude access to a user's account on Vapi, which the listing describes as a platform for building voice AI agents that make and answer phone calls. These cases match common needs to the connector's capabilities.

**You want to know which agent a phone number reaches.** Ask about phone numbers. Claude can see your Vapi numbers and the agent that each one routes to. The relevant tools include `list_phone_numbers` and `get_phone_number`.

**You want an agent to call someone.** Ask Claude to start an outbound call from one of your agents. The connector's call tools include `create_call`.

**You want to find out how a call went.** Ask for a call review. Claude can list calls, then read the transcript, the summary and the outcome to see what happened. The tools `list_calls` and `get_call` sit alongside `create_call` in the connector's tool list.

**You are unsure how Vapi recommends building something.** Ask Claude to look it up. The connector supports searching Vapi's documentation via Vapi's docs provider, and it can load Vapi's best-practice skills, so that agents are built "the recommended way," as the listing puts it. The tool list also includes `ask_vapi_docs`, `get_api_schema` and `get_connection_info`.

These capabilities can be combined. To investigate a call that seemed to reach the wrong agent, you could have Claude check the routing of your numbers and then read the call's transcript.